Level 2 in the Agent Skills loading scheme on Claude Platform has a token cost of under 5k tokens. The level consists of the `SKILL.md` body, with its instructions and guidance. Claude loads it when the Skill is triggered, which happens when a request matches the Skill's `description`. For comparison, Level 1 metadata (the `name` and `description` fields) is loaded at startup and costs about 100 tokens per Skill.